**Q: My understanding is that Asana makes you build each AI agent yourself before it can do anything. Is that accurate?**

No. Asana offers 30+ prebuilt agents, called AI Teammates, which its Claude Marketplace listing presents as ready to go. They cover three areas: marketing, ops, and IT. A team can start with these existing Teammates. The listing also claims that the AI Teammates learn from the team's feedback, and it says the effect is that "every workflow starts smarter than the last."